**Q: My backend has to create meetings, look up users and pull recordings and reports from Zoom. I figured the Zoom plugin would hand all that to its meeting SDK skill. Right?**

No, that work goes to `zoom-rest-api`. The Query Routing Playbook in the partner-built Zoom plugin (in Anthropic's knowledge-work-plugins repository) routes API operations on meetings, users, recordings and reports to the `zoom-rest-api` skill, which handles server-side Zoom resource management. The `zoom-meeting-sdk` skill has a different job, meeting runtime integration, and it is the route for embedding full Zoom meetings or webinars. The playbook's example of a Linux bot shows the split: `zoom-rest-api` covers meeting provisioning, while `zoom-meeting-sdk` covers runtime join and control.